# How to save an auto-compact size for Claude Code cloud sessions

The auto-compact window decides how much context a Claude Code conversation fills before it is compacted. You can store a size on your claude.ai account so that cloud sessions pick it up.

1. Sign in to Claude Code with a claude.ai subscription.
2. Open a session in the terminal, VS Code, the Desktop app or claude.ai/code. In the terminal or VS Code, check that you run v2.1.340 or later and that feature-flag fetching is on.
3. Make sure the session is not a project thread and that the `CLAUDE_CODE_AUTO_COMPACT_WINDOW` environment variable is unset.
4. Select the model you want the size to apply to, since it is saved for the current model.
5. Run the command with a size of at least 100K tokens:

```text
/autocompact 500k
```

## Which sessions use the saved size

Most cloud sessions that you start yourself, such as those from claude.ai/code, adopt it. An override can replace it, for instance a window in the repository's `.claude/settings.json` or a `CLAUDE_CODE_AUTO_COMPACT_WINDOW` variable defined in the cloud environment.

Three session types never read the account's size: project threads, cloud scheduled tasks and self-hosted sessions.

## Undoing it

To remove the size stored for the current model, run:

```text
/autocompact auto
```

The same command puts the model back on the window that Anthropic tunes for it.